**Two `err` variables in the runner loops: is one redundant?**

*Refactoring some Claude API Go code that uses the beta streaming tool runner. Both the outer and inner `range` return an `err`. I'd like to blank one out with `_`. Which?*

Keep both. `runner.AllStreaming(ctx)` yields `events, err` pairs, and every `events` value is ranged over in turn to yield `event, err` pairs. Each level reports an error of its own, so a check belongs at the top of each loop:

```go
for events, err := range runner.AllStreaming(ctx) {
    if err != nil { log.Fatal(err) }
    for event, err := range events {
        if err != nil { log.Fatal(err) }
        fmt.Print(event.Delta.Text)
    }
}
```

The `runner` is the value returned by `client.Beta.Messages.NewToolRunnerStreaming`, the Go SDK's beta helper that builds each message and runs its tool calls.